The Raw Data Pipe is how video is handled in the Zoom Video SDK on Linux, which has no Canvas API. An app receives frames only after subscribing to each user's video pipe. The Zoom plugin's troubleshooting guide does this in the `onUserVideoStatusChanged` callback, iterating over the user list:

```cpp
void onUserVideoStatusChanged(..., IVideoSDKVector<IZoomVideoSDKUser*>* userList) override {
    for (int i = 0; i < userList->GetCount(); i++) {
        IZoomVideoSDKUser* user = userList->GetItem(i);
        IZoomVideoSDKRawDataPipe* pipe = user->GetVideoPipe();
        pipe->subscribe(ZoomVideoSDKResolution_720P, videoDelegate);
    }
}
```